Tomás runs an MCP server that generates architectural reports. Some requests turn out to be heavy only after they arrive, and he wishes he could defer them even when the caller never marked the request for background handling.

The redesign in SEP-2663, the Model Context Protocol Tasks Extension proposal created on 2026-04-27, permits this. A server may return a task, meaning a handle the client polls, in response to an ordinary request that carries no `task` flag. The per-request opt-in disappears, as does the preliminary `tools/list` call, leaving the extension capability as the single handshake point. His server advertises it in its `server/discover` response:

```jsonc
{
  "result": {
    "capabilities": {
      "extensions": {
        "io.modelcontextprotocol/tasks": {},
      },
    },
  },
}
```

The client still has to include the extension in its own per-request capabilities. The current MCP specification outranks this Final SEP.